Finding out who a person collaborates with most is something Windmill does by means of organizational network analysis, and a user can ask for the result in Claude. The same feature area also answers queries for aggregated stats. Both fall under workforce insights in the Windmill HR connector, whose tool list includes `ona_collaborators_top_query`.